**Q: How many tools does the Typefully integration give Claude, and which ones handle drafts, the queue, and media?**

The listing for Typefully, a social media scheduler, on Claude's marketplace shows 24 tools. Five have names that concern drafts: `create_draft`, `edit_draft`, `get_draft`, `list_drafts`, and `delete_draft`. Two concern the queue: `get_queue` and `get_queue_schedule`. Media is covered by another pair, `create_media_upload` and `get_media_status`. For tags there is a single tool, `create_tag`. Those groups account for ten of the 24. The remaining 14 include tools for comments, threads, and engagements, along with `get_me`, `list_social_sets`, `get_social_set_details`, and `linkedin_resolve_linkedin_organization_from_url`.